Production code that humans have reviewed many times can still contain unknown vulnerabilities, and patching does not address them, because patches fix known flaws in dependencies. Most long-running code has never been analyzed by a frontier model, and such an analysis tends to turn up issues that earlier reviewers missed. Running it first lets defenders find what modern LLMs can find before an attacker does. This argument comes from Anthropic, in guidance titled "Preparing your security program for AI-accelerated offense," which appeared the same week as the Project Glasswing announcement.